Seeing `404`, a developer at a digital library service assumes that the Slack channel for the cataloging team couldn't be found and starts rechecking channel details. The response body points elsewhere:

```text
settings.environment_id: names no environment the organization can use
```

Its code is `slack_channel_set_up_environment_not_found`. The Claude Tag API (beta, Claude Enterprise organizations only) returns it when a setup request for a new Slack channel names an environment that the API can't find. The channel itself was set up and stays that way, with nothing stored, and its ID is in `error.details.slack_channel_id`. The value to correct is the environment setting. Once it names an environment the organization can use, the developer either changes the channel's settings or sends the setup request again.